**Login counts look fine, but leadership keeps asking whether Claude Enterprise is actually helping anyone. I assumed a dashboard would tell me that. What should I be measuring?**

The impact targets that Anthropic's Claude Enterprise administrator guide suggests come from asking your users, not from a dashboard. There are three of them:

- **Time saved:** 3+ hours per user per week, gathered through a user survey.
- **Satisfaction:** a user satisfaction score of 4.0 or higher out of 5.0, collected in a quarterly survey.
- **Tasks augmented by Claude:** 5+ per week, based on user self-reports.

Dashboards and analytics cover the separate activity metrics, such as weekly active users and messages per user. To answer the question about value, plan for surveys and self-reporting as part of your deployment.